"Can we skip registering this one with Anthropic?" asks a developer at a travel-itinerary company. A boutique tour operator has just signed up for the Claude-powered trip planner, which runs on Amazon Bedrock, and it won't use Enterprise Frontier Safeguards (EFS), the feature that keeps retained prompts and responses in storage the customer controls.

The tour operator still gets a user profile, the record that identifies an end customer to Anthropic. What changes is how the profile is made: for an end customer without EFS, the platform creates it without the attestation. No Bedrock project is needed either. The planner's requests for this operator carry only the user profile ID, which goes in the body as `user_profile_id` with the Messages API or `InvokeModel`, and in `additionalModelRequestFields` with `Converse`. If those requests are retained, Amazon stores and reviews them.